During code review at a cinema chain, a pull request adds one more manifest to the Argo CD Application for Claude's connector to the showtime scheduler. The manifest defines the Secret holding the team's own certificate authority. The author likes having the whole deployment in one place.

The reviewer should ask for that file to come out. When the Claude Enterprise MCP tunnel stack runs on Argo CD with your own CA, the CA's Secret stays out of the Application's manifests. Inside them, a prune or a cascading delete could remove it.

This Secret is separate from the one that the stack's setup component creates, which stores the certificates and carries the Application's name. The own-CA arrangement has a second rule as well: after the first sync, set `setup.skip: true` in the chart values and sync again.